Auto-pagination in the Anthropic Python SDK applies to the return value of any `list()` call, including `client.messages.batches.list()` for the Claude Message Batches API. Iterating that value directly moves across all pages of results. The `.data` attribute behaves differently: it contains the items of the current page only, so indexing into it does not give the full set.

```python
# Iterates across all pages
for batch in client.messages.batches.list(limit=20):
    print(batch.id)
```